**Q: I'd love for Claude to look up coworkers and tell me which teams and channels I'm in through our Microsoft 365 connector. What does our Claude for Government admin need to find?**

Point your admin to the Microsoft 365 connector's **Read access** list under Config > Integrations. Claude for Government release 2026.09.30.1 added three permissions to that list: `People.Read`, `Team.ReadBasic.All` and `Channel.ReadBasic.All`. They let Claude search for people and list a member's teams and channels. The permissions require Claude Desktop 1.32885.1 or later, so make sure your own app is at that version or newer.